Dana, a DevOps engineer, set up a GCP service-account key so Claude Tag could read her company's Google Calendar. In a new thread, in a channel where the connector is on, she asked `@Claude what can you access from this channel?` and saw Google Calendar in the reply. She still wants proof that Claude can fetch real data.

The confirming test is a read. In that same thread, Dana asks Claude for something from the service:

```text
@Claude what's on today's calendar?
```

For a Google Drive connector, asking for a named document serves the same purpose. With a service account, Workspace data needs domain-wide delegation configured in the Google Admin console, and if that entry lacks a requested scope, Claude reports HTTP 502 with a reason that starts with `injection failed ("<connection name>")`. With Google sign-in, the folders and calendars should be shared with the signed-in account before testing.